Keeping a Claude Console organization in order involves recurring work. Workspaces that nobody uses should be archived, and unneeded pending invites should be deleted. Member roles and permissions need regular review. API keys need their usage watched, their expiration (the `expires_at` field) audited, and periodic rotation. Both keys and workspaces should carry names and descriptions that mean something. These habits are among the best practices for the Admin API.